Priya builds data pipelines inside a company-issued development container, and she wants the newest plugins from her team's catalog. She runs this in the shell, with the catalog's name in place of `<name>`:

```shell
claude plugin marketplace update <name>
```

The command fails with `Marketplace '<name>' is seed-managed (<dir>)` and a hint to ask her admin.

This is expected Claude Code behavior. A marketplace is a catalog that Claude Code installs plugins from, and this one is seed-managed: an operator pre-populated it through `CLAUDE_CODE_PLUGIN_SEED_DIR`. Because Claude Code handles such a marketplace as read-only, an update aimed at it by name stops with that message. Priya's next step is to follow the hint and ask the person who maintains the seed image to update the marketplace's content.